**Writing the two functions that the reference custom tool loop calls**

In Claude Managed Agents (under `client.beta` in the TypeScript SDK), a custom tool is one that the developer's client runs. Anthropic's reference loop for such tools leaves two functions to the developer: `callTool`, which executes a tool and returns its text, and `approvedByUser`, which asks a person whether a call may run. In the basic streaming loop they take only a name and an input. The reference loop passes a third argument, an `AbortSignal`:

```typescript
const approved = await approvedByUser(call.name, call.input, signal);
// ...
text = await callTool(call.name, call.input, signal);
```

Each function should quit as soon as that signal aborts.

Two properties of the loop shape `callTool`. Pending calls are answered side by side, so several invocations can be in progress together. The loop also rebuilds every call's state from the session's events, which is how it recovers after a reconnect or restart. If the process dies while a tool is running, that tool runs a second time, so an operation such as creating an order has to be safe to repeat.

`approvedByUser` is not the only route to a decision. Whichever `user.tool_confirmation` for a call is processed first settles it, no matter who sent it, and an allow ends a prompt that is still open. The same rule lets a script approve its own call if it can use an API key, a Claude API access token or a self-hosted worker's cloud credentials. Keep all three out of scripts' reach.